The Claude for Nonprofits plugin lets staff ask "Can I use Claude for this?" and receive an answer based on their organization's own AI policy. For organizations with no policy yet, Anthropic points to a Claude Academy tutorial, "Claude for Nonprofits: Data handling and your AI use policy." It walks admins through how Claude handles their data and how to draft and roll out a simple AI use policy.